The inventory-planner skill in Anthropic's Small Business plugin needs a SKU (an item's stock identifier) or item ID for everything it does, and it cannot proceed for an item that has none. Units sold by date feed velocity, the rate at which an item sells; without them there is no velocity and no stockout date, so the item is flagged. Stock on hand feeds days of cover, meaning how long current stock will last. An item missing that count is flagged too, since velocity alone cannot say when it runs out.